**The life cycle of a server-held Claude conversation**

First the client hands the Claude Messages API everything: all `messages`, `system` and `tools`. On following turns it sends only what is new and points back at the last response. If the server can no longer pick up the conversation, the client submits the whole history again from its own records. In message threads (beta), these stages are called create, continue and replay, and they map onto two `thread` values:

```json
{"type": "create"}
{"type": "continue", "previous_message_id": "<previous response id>"}
```

A replay reuses the first value.